**Q: We want our app to start live streams, post Q&A questions and turn on interpretation through the Zoom Meeting SDK. Am I right that all three of those controllers are only there on Windows?**

A: Yes. The singleton hierarchy guide for the Zoom Windows Meeting SDK, shipped with the partner-built Zoom plugin in Anthropic's knowledge-work-plugins repository, marks all three as Windows-only. Each one is a Level 2 leaf directly under the meeting service. A live stream is started via `IMeetingService` → `IMeetingLiveStreamController`. Q&A questions are added via `IMeetingService` → `IMeetingQAController`. Interpretation is enabled via `IMeetingService` → `IMeetingInterpretationController`. The guide places them in the group guarded by `#if defined(WIN32)`, apart from the cross-platform controllers.